Claude's 5-minute prompt cache, the default lifetime for a prefix marked with `cache_control`, is the right setting for prompts in steady rotation. A prompt that goes out more often than every 5 minutes keeps refreshing its cache entry, and those refreshes carry no additional charge. The 1-hour cache is offered at additional cost, so frequently reused content, such as a system prompt attached to a constant stream of Claude API requests, should not be moved to it.

```json
"cache_control": {"type": "ephemeral"}
```